An online shop lets its support agent issue refunds, but a staff member signs off on each one. The developer's code pays out in the same step as the click on "approve", before the server has acknowledged the decision.

In a Claude Managed Agents session with async tools, where the agent keeps working while calls are open, the order is different. Any tool-use event whose `evaluated_permission` is `ask` should be allowed or denied when it arrives, without waiting for an idle. The client does so with a `user.tool_confirmation` event. For an allowed custom tool, the kind the client runs itself, execution begins only when the server echoes that confirmation back. In Python:

```python
client.beta.sessions.events.send(session.id, events=[
    {"type": "user.tool_confirmation", "tool_use_id": call.id, "result": "allow"}
])
```

The refund function starts after the echo. A pending approval holds only its own call, so the agent continues meanwhile.